D&B Risk Analytics, Dun & Bradstreet's plugin for Claude, is described in its marketplace listing as a way for teams to execute risk workflows. The company's examples are KYC/KYB (know your customer and know your business checks), entity resolution, screening and alert triage, followed by "and more". Dun & Bradstreet says these workflows use relationship-aware business context from the D&B Commercial Graph™.